**Hey all, I copied a thinking config from an old project into my Claude Haiku 5.5 app and got a 400. The config is `{"type": "enabled", "budget_tokens": 2048}`. What's wrong with it?**

The budget is the problem. Claude Haiku 5.5 supports adaptive thinking only, so the fixed-budget style that older Claude models use isn't available, and the Claude API returns a 400 whenever a Haiku 5.5 request contains `budget_tokens`. Picking a different number won't help.

The fix is to delete that config from your request. Adaptive thinking is on by default on Claude Haiku 5.5, so you don't have to enable anything: a `client.messages.create` call in the Python SDK with no `thinking` argument already runs with it.